LibreOffice, installed in headless form, converts Office documents inside cloud sandboxes of Claude Managed Agents (beta), the isolated Linux containers for `cloud` environments. For general document conversion, `pandoc` is there as well. Python code can draw on the document libraries openpyxl, python-docx and python-pptx. These three are installed only for the default `python3` interpreter, Python 3.11, and not for the other installed Python versions.